**Q: My Zoom User OAuth access token has expired. Refreshing it goes to the same token endpoint with the same headers and just a different grant type, correct?**

Correct. The Zoom plugin's authentication-flows guide, in Anthropic's knowledge-work-plugins repository, shows the refresh as a POST to `https://zoom.us/oauth/token`, the endpoint also used to exchange an authorization code. The headers are unchanged: `Authorization: Basic` with base64-encoded `CLIENT_ID:CLIENT_SECRET`, and `Content-Type: application/x-www-form-urlencoded`. Only the body differs, becoming `grant_type=refresh_token&refresh_token=REFRESH_TOKEN`, where the placeholder stands for your refresh token.

```bash
curl -X POST "https://zoom.us/oauth/token" \
  -H "Authorization: Basic $(echo -n 'CLIENT_ID:CLIENT_SECRET' | base64)" \
  -H "Content-Type: application/x-www-form-urlencoded" \
  -d "grant_type=refresh_token&refresh_token=REFRESH_TOKEN"
```